In the activity feed of Elena's operations bot, every side job shows the same gear icon. She has been guessing the kind of job from its wording and wants a firmer basis.

The Python Agent SDK's `TaskStartedMessage`, sent when a background task (work tracked outside the main turn) starts, includes one. Its fields are `task_id`, `description`, `uuid`, `session_id`, and the optional `tool_use_id` and `task_type`. The `task_type` field names the kind, with values such as `"local_bash"` for background Bash commands and Monitor watches, `"local_agent"` for subagents, `"mcp_task"` for background MCP tool calls, and `"remote_agent"`.

```python
LABELS = {
    "local_bash": "Bash or Monitor",
    "local_agent": "Subagent",
    "mcp_task": "MCP tool call",
    "remote_agent": "Remote agent",
}


def label(message):  # message is a TaskStartedMessage
    return LABELS.get(message.task_type, "Other")
```

The fallback handles `None` and any value outside those examples.